**We're retiring an AWS role that Claude Tag used through federated agent access. How do I take the connection out?**

Delete it from the bundle that holds it:

1. Open the connection's bundle from the **Bundles** tab.
2. Under **What's in it**, open the connection's **⋮** menu and choose **Remove credential**.
3. Click **Delete** to confirm.

The same steps apply to any Claude Tag federated connection. Removal isn't instant for every type: Claude stops using a removed gateway at once, and a removed cloud role or authorization server within about a minute. AWS credentials already exchanged last 1 hour, the role session length.